**Question:** Is there data on how prompt wording and the effort setting interact on Claude? We picked our best prompt at one effort level and now want to ship at a lower one.

**Answer:** That direct interaction is unmeasured in the results behind the eval-driven cost-reduction procedure, so don't assume the prompt holds. Your winner was selected at the earlier effort point, and a prompt tuned under rich thinking may not hold up at lower effort. The insurance is the last step of the search: re-sample effort around the chosen point at n>=3 and treat that run as a joint confirm of model, prompt and effort together. Register its pass criteria before running, and use held-out cases if you have any.